**Q: Journal editor here. Any way to get Claude to show which preprints ended up at a particular journal or publisher?**

Claude's bioRxiv connector has a tool for this, `search_publisher_articles`. It takes preprints that went on to be published and filters them by a specific journal or publisher, using DOI prefixes. The prefix 10.1126, for example, corresponds to Science, so you could write: "Track preprints that were published in high-impact journals with DOI prefix 10.1126 (Science)." Filtering this way enables competitive analysis of which journals publish from the preprint pool, meaning the manuscripts that authors first shared on a preprint server without peer review.